Code that applies one optional property, such as `defer_loading` or `allowed_callers`, to every entry in a Claude API `tools` array has to skip one tool in particular. The wait tool, declared with type `wait_20261101` as part of async tools, triggers a 400 error when it carries either of those. The same error results from `strict`, `input_examples`, or `eager_input_streaming`. A `cache_control` breakpoint is the single tool definition property that the wait tool permits.